**Why a Mac shows `Fn+↓` and not `Ctrl+End`**

Mac users of Claude Code's fullscreen rendering, a research-preview mode, are told to click or to scroll with `Fn+↓` when they have scrolled away from the latest message. `Ctrl+End` is left out of the suggestion since a Mac keyboard can't get that chord through to Claude Code. The text changes if you assign a custom chord to `scroll:bottom`, after which every platform displays that chord. This adaptive text is the keyboard hint of the `Jump to bottom` button.